Checking links across a city library's reading lists, an agent on Claude Fable 5.1 hits a tool error and closes with a neat list of remaining steps. The librarian wanted the steps done.

A paragraph in the autonomy block, a system prompt addition for Claude Fable 5.1, targets this ending:

```text
Before ending your turn, check your last paragraph. If it is a plan, an analysis, a question, a list of next steps, or a promise about work you have not done ('I'll…', 'let me know when…'), do that work now with tool calls. That includes retrying after errors and gathering missing information yourself. Do not stop because the context or session is long. End your turn only when the task is complete or you are blocked on input only the user can provide.
```

Under it, the tool error calls for a retry, and the step list becomes tool calls. Two exits remain: the job is finished, or only the librarian can unblock it.